**I've just started handling our Claude API setup. We registered an OpenTelemetry destination a while ago, and now there's another workspace I'd like on its list. Is there a call just for that?**

There is. The Claude API's Organization endpoints include Add a Telemetry Destination Workspace, which puts one workspace on a telemetry destination's workspace list. A telemetry destination is the OpenTelemetry destination that you registered for your organization. Send a POST request whose path carries two IDs, the destination's first and the workspace's last:

```
POST /v1/organizations/telemetry_destinations/{destination_id}/workspaces/{workspace_id}
```

Each request adds the single workspace named by `{workspace_id}` to the list of the destination named by `{destination_id}`.